**I avoid ctrl+enter in Claude Code while something is running, because it cancels the turn. Is that still how it works?**

That behavior is out of date. The shortcut is called "send now", and it is bound to ctrl+enter or ctrl+x ctrl+s. Claude Code 2.1.281 (September 23, 2026) changed send now to move running tools to the background instead of cancelling the turn. If Claude is in the middle of a long tool run and you send a message with either key combination, the running tool goes to the background and the turn is not cancelled. If you still see the turn being cancelled, run `claude --version` to check whether your install is older than 2.1.281.